Test requests in Claude for M365, Anthropic's add-ins for Office apps, are short calls that check which models and features an endpoint supports, such as web search and code execution. They carry none of the identifiers found on requests for a model response. That means they include no add-in name, no random device identifier, no session ID, and no account ID.